Four numbers describe how an MCP server evaluation went overall. One measures correctness: accuracy, as correct answers over the total. One measures time: the average task duration. Two measure tool use: the average tool calls per task and the total tool calls. Together they make up the summary statistics in the report that the mcp-builder skill's `evaluation.py` script produces, a script found in Anthropic's anthropics/skills GitHub repository.